**Compliance API Activity Feed: how do I pull only the Security posture entries, oldest first?**

Filter with `activity_types[]=org_security_control_attestation_updated`. Add `created_at.gte` to set the earliest `created_at` you want to read, and `order=asc` so the oldest activities come back first. In cURL:

```bash
curl --fail-with-body -sS -G \
  "https://api.anthropic.com/v1/compliance/activities" \
  -H "x-api-key: $ANTHROPIC_COMPLIANCE_ACCESS_KEY" \
  -H "anthropic-version: 2026-10-21" \
  --data-urlencode "activity_types[]=org_security_control_attestation_updated" \
  --data-urlencode "created_at.gte=2026-10-20T00:00:00Z" \
  --data-urlencode "order=asc" \
  --data-urlencode "limit=5000"
```

The `x-api-key` header carries a Compliance Access Key, which must cover the organization and have the `read:compliance_activities` or `read:org_audit` scope. This request reads activities created at or after midnight UTC on October 20, 2026. Change that timestamp to suit your own starting point.